Sign in with Claude serves existing customers of a plugin as well as new ones. A user who already has an account with a plugin can link to that account with their Claude account. Anthropic, which announced the feature in beta on December 16, 2026, says this linking helps plugin developers get more of their existing users connected. Plugins connect Claude to apps and tools.